**FiftyOne plugin for Claude: detection only, or other tasks too? And which metrics?**

Detection is one of three tasks. The model skills of the FiftyOne plugin, listed in the Claude plugin marketplace, run Zoo models for detection, classification and segmentation. They then evaluate the results with mAP, precision, recall and confusion matrices. Both steps are requested in natural language. The plugin's listing suggests "Run object detection on my dataset using a Zoo model" for inference and "Evaluate my model predictions against ground truth" for evaluation. The skills connect to the FiftyOne MCP Server (`fiftyone-mcp`), which must be running for dataset operations.